**Our priorities shifted after a competitor review. Can Claude Cowork help me reshuffle the roadmap, or does it only edit one that exists?**

Use `/roadmap-update`, a skill in the Product Management plugin for Claude Cowork. Despite its name, the skill does three jobs: it updates a product roadmap, creates one, or reprioritizes one. Reshuffling after a competitor review falls under reprioritizing, and a team with no roadmap yet can use the same skill to make one.

It sits in the same plugin as `/competitive-brief`, the skill that creates a competitive analysis brief, so adding the plugin gives you both. If your admin manages plugins, check whether Product Management has been made available to you.